**Prompting a Claude Code plugin install from Go**

For a tool written in Go, recommending its plugin to Claude Code users takes one conditional write to `os.Stderr`. The condition tests the `CLAUDECODE` environment variable so that nothing extra prints when the variable is unset:

```go
if os.Getenv("CLAUDECODE") != "" {
    fmt.Fprintln(os.Stderr,
        `<claude-code-hint v="1" type="plugin" value="example-cli@claude-plugins-official" />`)
}
```

The plugin must be listed in an official Anthropic marketplace, and its name there replaces `example-cli`. The raw string being written is the `<claude-code-hint />` tag.